**README: the repository-grants directory**

This directory stores the GitHub repositories that our Claude Tag Bundles grant. A Bundle can give Claude access to repositories wherever it is attached in Slack. On merge, a job sends each file to the beta Claude Tag API, which is open to Claude Enterprise organizations only.

**File contents.** Each file names a Bundle's `capp_` ID, a write access list and a read-only list. An update replaces every list it sends, so each list must be complete. Refresh names from a new read before editing, since a renamed repository's former name can grant access to another repository that took the name.

**These files are not the only writer.** Nothing can lock a Bundle's lists. Someone can edit them in claude.ai after a merge, and that edit stands because it came later. Equally, the next merge removes a claude.ai addition that the file lacks.

**Not every Bundle belongs here.** Some Bundles change only in claude.ai, and the API can't edit them. Keep those out of this directory and make their changes in claude.ai.

**Reusing this job in another organization.** An organization with restricted changes can't add repositories to a Bundle. That also rules out turning an entry like `acme-labs/*` into a list of single repositories, because the replacement is treated as an addition.

**Don't cite these files as an access audit.** Even a Bundle's live lists leave out some access that the Bundle can hold.